Take an agent in Claude Managed Agents that reads pages from two sites chosen beforehand, inside an environment whose `networking` is `limited`. Three things get configured. `web_fetch` is set to `enabled: true` in the `configs` of `agent_toolset_20260401`. The two sites are added to the tool's `allowed_domains`. Because of the `limited` choice, they are also added to the environment's `allowed_hosts`. This double entry applies equally when the enabled web tool is `web_search`.